Sorting seemed like a harmless tidy-up. A C# developer at an insurance brokerage alphabetized the hosts in a rule for Claude and submitted it, assuming that a reordered list would count as something new. The Claude Tag API answered `409`:

```text
another Bundle Domain of the bundle has the same match and action
```

The code is `domain_already_exists`. A domain entry is a Bundle's rule that allows or blocks hosts, and the API compares two fields to spot a duplicate: `match` and `action`. The C# and Go SDKs name them `Match` and `Action`, and the Rust SDK calls the first one `request_match`. The order of the lists in `match` doesn't matter, so the alphabetized version equals the original. The ID of the entry that's already there is in `error.details.domain_id`.

The Claude Tag API is in beta and is available to Claude Enterprise organizations only.